**Listing a workspace's service accounts from the command line**

Getting a workspace's service account members over curl takes the workspace ID in the URL and an `org:admin` OAuth access token in the `Authorization: Bearer` header. An Admin API key will not work as that token. The request may also send `anthropic-version`, though that header can be left out.

```bash
curl https://api.anthropic.com/v1/organizations/workspaces/$WORKSPACE_ID/service_accounts -H 'anthropic-version: 2026-10-21' -H "Authorization: Bearer $ANTHROPIC_API_KEY"
```

This command calls the Claude API's List Service Account Workspace Members endpoint, with the OAuth token stored in `$ANTHROPIC_API_KEY`.